**Data and privacy page: adding an Azure CMEK key on Claude Enterprise**

**Data and privacy**, under **Organization settings** in claude.ai, is where Claude Enterprise organizations add a customer-managed encryption key (CMEK). Find **Encryption keys** on that page and click **Add key**. Enter a **Display name**, select **Azure Key Vault**, tick the checkbox confirming that you have read the CMEK documentation, and click **Continue**. Only one key can be added, it applies to the whole organization, and adding it can't be undone.